# How to Write the Include Block for a Zoom Video SDK Linux Program

The Zoom plugin's Linux reference, in Anthropic's knowledge-work-plugins repository, lists the essential headers for the Zoom Video SDK. The steps below assemble them in order.

**Step 1: bring in the SDK object and its callbacks.** `zoom_video_sdk_api.h` provides `CreateZoomVideoSDKObj` and `DestroyZoomVideoSDKObj`. The main singleton interface, `IZoomVideoSDK`, comes from `zoom_video_sdk_interface.h`, and the session event callback interface, `IZoomVideoSDKDelegate`, comes from `zoom_video_sdk_delegate_interface.h`.

**Step 2: add the definition headers.** Structures and enums live in `zoom_video_sdk_def.h`, platform definitions in `zoom_video_sdk_platform.h`, and raw data types in `zoom_sdk_raw_data_def.h`.

```cpp
#include "zoom_video_sdk_api.h"
#include "zoom_video_sdk_interface.h"
#include "zoom_video_sdk_delegate_interface.h"
#include "zoom_video_sdk_def.h"
#include "zoom_video_sdk_platform.h"
#include "zoom_sdk_raw_data_def.h"
```

**Step 3: add the feature helpers.** Helper headers sit in the `helpers/` folder, and most follow the pattern `zoom_video_sdk_<feature>_helper_interface.h`. Ten feature names fit the pattern: `user`, `audio`, `video`, `share`, `chat`, `recording`, `livestream`, `livetranscription`, `phone` and `video_source`.

```cpp
#include "helpers/zoom_video_sdk_user_helper_interface.h"
#include "helpers/zoom_video_sdk_audio_helper_interface.h"
#include "helpers/zoom_video_sdk_video_helper_interface.h"
#include "helpers/zoom_video_sdk_share_helper_interface.h"
#include "helpers/zoom_video_sdk_chat_helper_interface.h"
#include "helpers/zoom_video_sdk_recording_helper_interface.h"
#include "helpers/zoom_video_sdk_livestream_helper_interface.h"
#include "helpers/zoom_video_sdk_livetranscription_helper_interface.h"
#include "helpers/zoom_video_sdk_phone_helper_interface.h"
#include "helpers/zoom_video_sdk_video_source_helper_interface.h"
```

**Step 4: type the two exceptions as written.** Two essential headers in `helpers/` drop the word `helper` from their suffix. One is for the command channel, and the other is for sending raw audio data.

```cpp
#include "helpers/zoom_video_sdk_cmd_channel_interface.h"
#include "helpers/zoom_video_sdk_audio_send_rawdata_interface.h"
```

The finished block has eighteen lines: six top-level headers and twelve from `helpers/`.